Priya maintains the small server that carries out browser actions for her company's assistant, built on the Claude Messages API. She wants one function that recognises every browser request and routes it to the right handler, instead of a separate parser per action.

This works because every browser toolset `tool_use` block, from `BrowserScrollToolUseBlock` to `BrowserWaitToolUseBlock`, has the same outer fields: `type: "tool_use"`, an `id` string, a `caller` (a `ToolUseCaller`, which says whether the model or a server tool on its behalf invoked the call), an `input` object, a `name`, and `toolset_name: "browser"`. The `name` gives the action, such as `"scroll"`, `"type"`, `"key"` or `"wait"`, and the shape of `input` depends on that action.

```python
def route(block, handlers):
    if block["type"] == "tool_use" and block["toolset_name"] == "browser":
        return handlers[block["name"]](block["input"])
```